Discarding a response field that today's code never reads is a mistake during Linked billing setup (beta, Claude Platform). You may bill everything through your operator service account now and want a separate credential per customer later, and that design needs what the code exchange returned. Those values are the OAuth tokens, and the exchange doesn't repeat them. If you asked for a refresh token and didn't keep it, the only route to another is unlinking the customer, who must then link once more.